**`BetaManagedAgentsMemoryStore` as the response of Archive a Memory Store**

`BetaManagedAgentsMemoryStore` is the object returned by the Claude API's beta endpoint `POST /v1/memory_stores/{memory_store_id}/archive`, which irreversibly archives a memory store (a named container for agent memories). An example 200 response has eight fields: `id`, `archived_at`, `created_at`, `description`, `metadata` with string values, `name`, `type` set to `"memory_store"`, and `updated_at`.

```json
{
  "id": "id",
  "archived_at": "2019-12-27T18:11:19.117Z",
  "created_at": "2019-12-27T18:11:19.117Z",
  "description": "description",
  "metadata": {
    "foo": "string"
  },
  "name": "name",
  "type": "memory_store",
  "updated_at": "2019-12-27T18:11:19.117Z"
}
```